Todos that are no longer needed should vanish from a Claude Agent SDK progress display instead of lingering with a stale status. The signal for removal is a `TaskUpdate` call whose `status` is `"deleted"`, and the tracker responds by dropping that ID from its task map. Every other update is applied only to a task the tracker already knows, overwriting `status` and the in-progress label `activeForm` when the call supplies them.

```typescript
type Task = { subject: string; activeForm?: string; status: string };

function applyUpdate(
  tasks: Map<string, Task>,
  taskId: string,
  input: { status?: string; activeForm?: string; active_form?: string },
) {
  if (input.status === "deleted") {
    tasks.delete(taskId);
    return;
  }
  const task = tasks.get(taskId);
  if (!task) return;
  if (input.status) task.status = input.status;
  const active = input.activeForm ?? input.active_form;
  if (active) task.activeForm = active;
}
```